When a participant leaves a full-page Zoom meeting embedded with the Zoom Meeting SDK for Web Client View, the browser is redirected to a URL that the app chose at setup. The app must supply that address, because it is the option marked required when calling `ZoomMtg.init()`; its name is `leaveUrl`. To react to initialization working or failing, the app passes functions as `success` and `error` in the same options object.

```javascript
ZoomMtg.init({
  leaveUrl: string,   // URL to redirect after leaving
  success: Function,
  error: Function,
});
```